# Worked example: fixing a Python test suite in a Claude Code cloud session

Priya maintains a Python service that analyzes data with pandas and scikit-learn, stores results in PostgreSQL, and caches them in Redis. She is on a Team plan. Claude Code cloud sessions are also available on Pro, Max, and Ultra plans and with Enterprise seats that include Claude Code.

**What she doesn't install.** The session's virtual machine already has Python 3.x with pip, poetry, and uv, along with pytest, black, mypy, and ruff. Data packages such as pandas, scikit-learn, SciPy, and matplotlib are included. PostgreSQL 16 and Redis 7.0 are on the machine too, as are docker, dockerd, and docker compose should she prefer containers, plus the utilities git, gh, jq, yq, ripgrep, tmux, vim, and nano.

**Starting the databases.** Neither database runs by default, so she asks Claude to start both. The commands are:

```bash
service postgresql start
service redis-server start
```

**Running the tests.** Tests are requested in the prompt. Priya writes: "fix the failing tests in `tests/`, and run pytest after each change." Because pytest comes with the pre-installed Python toolchain, it works without further setup. A Rust project would get the same result with cargo test.

**Reading the commit.** In a cloud session, Claude Code instructs Claude to add a git trailer, a labeled line closing the commit message, shaped as `Claude-Session: <url>`. Priya keeps it so that reviewers can reach the session transcript. To remove the instruction, she would set `attribution.sessionUrl` to `false` in a settings file that the session reads.